**Mapping positions back to a full-size screenshot**

Ayumi builds a design-review tool in Python. Her agent opens large mockups, and she needs to convert positions between the resized picture and the original file.

When the `Read` tool in the Claude Agent SDK for Python opens an image, the output's `type` is `"image"`. Its `file` object holds `base64` image data, `originalSize` in bytes, and its own `type`, the MIME type: `image/jpeg`, `image/png`, `image/gif` or `image/webp`. For coordinate mapping there is an optional `dimensions` object with `originalWidth` and `originalHeight` in pixels, plus `displayWidth` and `displayHeight` measured after resizing.

The object and each of its four values are optional, so she checks before dividing:

```python
def x_scale(output: dict) -> float | None:
    dims = output["file"].get("dimensions") or {}
    original = dims.get("originalWidth")
    shown = dims.get("displayWidth")
    if original and shown:
        return original / shown
    return None
```